Kwame's idea for the Model Context Protocol (MCP) has come up at two working group meetings, and opinions are still divided. He has half-finished text and some experimental code scattered across personal notes, and he is unsure where it should live. Protocol changes go through a Specification Enhancement Proposal (SEP), which is written once the working group reaches consensus and should be one the group wants to sponsor. Until a group agrees to sponsor it, work in progress lives in a draft pull request, so that is the home for Kwame's material. The SEP should include a prototype that meets the project's Prototype Requirements, which he checks his experimental code against. He is also encouraged to consider shipping the idea as an MCP extension where its shape allows.